**Q: Our labor rate isn't set yet, but a customer is waiting. Can Claude for Manufacturing's quote-build skill just multiply standard cost or our last sell price by the quantity so I have a rough figure?**

It treats both as prices by another name and rules them out while a required rate is unset. Standard cost may be cited only as a per-unit material basis, labelled standard, and is never extended by the job quantity into a total. Prior sales may be listed as history, one line each with order, date, quantity and price. They are never multiplied by the requested quantity, headed "unit price," or offered as a guide to this job.

Asking for "just a ballpark" or to "use a typical shop rate" gets the same answer: Claude is told to decline without naming a rate and not to produce the ballpark some other way.